**Troubleshooting Anthropic Sandbox Runtime (srt) on Linux**

**`git config` on the host reports "could not lock config file".**
Check whether `.git/config.lock` is in `denyWrite`. Anthropic Sandbox Runtime (srt) uses bubblewrap, which denies a path only by mounting over it. An absent path under a writable directory therefore gets an empty read-only file (or an empty directory for a missing intermediate component) that the host sees while a sandbox is alive and that is removed afterwards.

**The empty file is still there after the process has gone.**
A process ended by `SIGKILL` or an out-of-memory (OOM) kill has no exit event and cannot clean up. Nothing removes the leftover later, because it cannot be told from your own empty file or directory or from a mount point of another running sandbox. Later commands bind it read-only; remove it yourself.

**More is unreadable than `denyRead` lists, or a deny has no effect.**
An entry that cannot be inspected, behind an unsearchable parent or on a dead network mount, hides the deepest inspectable directory above it, including `allowRead` carve-outs named or resolving there. That stand-in is never `/`, so if only `/` remains the deny is not enforced. `SRT_DEBUG` logs which entry and why.

**The wrapped string has this form:**

```
/bin/sh -c '…' srt-args /proc/<wrapping pid>/fd/<n> bwrap … --args 9 …
```

The string is one `sh -c` argument, capped at 32 pages (128 KiB with 4 KiB pages). A profile that does not fit with 4 KiB to spare moves its mount paths to an unnamed `O_TMPFILE` file that the wrapping process holds open and bubblewrap reads on fd 9. The environment and command stay on the command line.